**Short Python snippet to renew Claude Linked billing tokens? And can I ship it as is?**

No Anthropic SDK covers `auth.claude.com`, so the refresh (Claude Platform OAuth, beta) is plain HTTP. `httpx2` comes with the Anthropic SDK:

```python
import httpx2

response = httpx2.post(
    "https://auth.claude.com/v1/oauth/token",
    json={
        "grant_type": "refresh_token",
        "refresh_token": refresh_token,
        "client_id": client_id,
        "client_assertion_type": "urn:ietf:params:oauth:client-assertion-type:jwt-bearer",
        "client_assertion": client_assertion,
    },
    timeout=10,
)
```

Here `client_id` identifies your app and `client_assertion` is the JWT from your identity provider that authenticates it. A successful response holds the new `access_token` and `refresh_token`.

Add failure handling before relying on it, because this bare call has none. Some retries after a failed refresh end the customer's connection, and some failures mean that you should pause refreshes for every customer.